**Losing configuration that no API response displayed**

It's possible to remove a Slack channel from Claude Tag and permanently lose settings that never appeared in the API. The beta Claude Tag API, open only to Claude Enterprise organizations, leaves some channel configuration unseen, yet a removal erases it with the rest. Among the unseen items are the lists of channel managers, skills, and plugins that belong to the channel. The place to review them ahead of the delete request is claude.ai.